To manage access, seats, and usage for an agency, or to view a personal account, a Claude for Government user starts in a browser. They enter the address that their agency has for Claude for Government and add `/gateway` to the end of it. The page that loads at that location is the Claude for Government portal.